**Code review: a new model on an old regional client (Python, `AnthropicVertex`)**

A pull request updates a service that uses Claude Models on Google Cloud (Google managed), Google's Agent Platform offering. It changes the model to Claude Sonnet 5.6 and leaves the client untouched:

```python
from anthropic import AnthropicVertex

client = AnthropicVertex(project_id="MY_PROJECT_ID", region="us-east5")

message = client.messages.create(
    model="claude-sonnet-5-6",
    max_tokens=1024,
    messages=[{"role": "user", "content": "Hey Claude!"}],
)
```

**Model ID: approved.** `claude-sonnet-5-6` is correct. Agent Platform IDs for Claude 4.6 and later models have no date suffix, as in `claude-sonnet-5-5`, `claude-sonnet-5`, `claude-sonnet-4-6` and `claude-haiku-5-5`.

**Region: change requested.** The value `"us-east5"` names one region, which selects a regional endpoint. Its host follows the pattern `{region}-aiplatform.googleapis.com`, here `us-east5-aiplatform.googleapis.com`, and requests are sent to that region only. Regional endpoints exist for single-region data residency and strict compliance mandates, and they are limited to Claude Sonnet 4.6 and earlier models. Claude Sonnet 5.6 is newer, so it has to be called through a global or multi-region endpoint.

**Suggested fix.** The US multi-region endpoint sends requests to any region in the United States, and switching to it takes one argument:

```python
client = AnthropicVertex(project_id="MY_PROJECT_ID", region="us")
```

The European Union equivalent is `region="eu"`. The value `region="global"` selects the global endpoint, the recommended type.

**If the service has to remain on `"us-east5"`.** Keep the region and use a model that regional endpoints can serve, meaning Claude Sonnet 4.6 or earlier, after confirming that this region offers it.